A request to your app's redirect URI doesn't prove by itself that a real approval took place. For Linked billing (beta) on Claude Platform, your back end confirms two things before going further. It proves that the returning browser is the one it sent to `auth.claude.com` by comparing the callback's `state` with the stored one. It proves that the callback originated with Claude by requiring `iss` to equal `https://identity.anthropic.com/users`. A missing value counts as a failure, just as a mismatch does, and in both cases the flow has to end there.